After a colleague left, Lucas inherited a payments service he has barely read. He has a feature to add, and he would also like to come away understanding how the service fits together.

The README of the Feature Development Plugin (feature-dev), in Anthropic's claude-plugins-official repository, suggests using the plugin for learning, because the exploration phase of the `/feature-dev` workflow teaches users about their own codebase. In that phase, Phase 2, Claude Code launches two or three `code-explorer` agents in parallel. They look at similar features, architecture and UI patterns, and return analyses with key files to read, followed by a summary of findings. Lucas runs the workflow for his feature and reads the files it points to. He can also call the agent directly:

```
"Launch code-explorer to trace how authentication works"
```